**Tool-design patterns in build-mcp-server**

`build-mcp-server`, the core skill of the MCP Server Dev plugin for Claude, selects a tool-design pattern as one phase of designing an MCP (Model Context Protocol) server. There are two candidates. One is one-tool-per-action, in which each action gets its own tool. The other is search+execute, the pattern intended for large APIs. This selection follows the deployment model recommendation in the skill's workflow.